**Decision guide: where to put new information during a Claude Messages API session**

A mid-conversation system message is a `role: "system"` entry appended to `messages`, available on supported models such as `claude-opus-5-6`, Claude Sonnet 5.5 and Claude Haiku 5.5. Use the cases below to choose a placement.

**Must it hold even if the end user asks for something else?** Choose the `system` role. Instructions in `user` turns are followed too, but they are attributed to the end user. System messages are attributed to you, the operator, and take precedence in a conflict. Appending one gives that priority without the prompt cache miss that comes from editing the top-level `system` field.

**Did your application notice a change in state?** Report it in a mid-conversation system message so that it is treated as an operator-level fact. Examples are files modified on disk, an auto-approve setting the user toggled, a different set of available tools, and a remaining token budget that fell under a threshold.

**Is it a reminder you repeat often?** Pick a turn-scoped system message, a kind that renders for a single turn and costs nothing afterward. A harness that says "request independent reads together" following each batch of tool results gets only the latest copy in front of the model, and no history has to be deleted.

**Did the user type something while tools were still running?** Relay it as a system message after the next tool result, so it can be merged into the current work and not handled as a new request to switch to. Claude Sonnet 5.5 and Claude Haiku 5.5 are the exception: there, add the user's words as a `text` block following the last `tool_result` within that same `user` message.